A required tag, in the project tags beta on Claude Enterprise plans, is a reporting category such as `cost_code` for which users must set a value on new projects created on the web. Once the value is there, the web interface lets an editor change it to another value but not remove it. The Admin API, which is also in beta and can set a project's tags from an organization's own systems, isn't bound by that restriction: it can still remove a required tag's value.